`postmortem-report` is a skill, meaning a folder of instructions an agent loads on demand, used in Part 4 of Anthropic's "Ship Your First Managed Agent" workshop. Its scope is narrow: it only says what a postmortem must contain. Building the PDF is left to the agent, which runs on `claude-opus-5-5` unless its model setting is changed. The agent writes its own code, runs that code in its sandbox (its cloud container), and includes charts that it computes from the log.